Session created, private repository never cloned: in Claude Managed Agents (beta), that sequence is what happens when no GitHub token accompanies the mount. The clone step runs into the missing credential only after creation has gone through, so the failure surfaces later than the create call. Public repositories behave differently and clone without any token. To mount a private one, set `authorization_token` on its `github_repository` entry in the session's `resources` list.